**I noticed Slint AI Plugins is marked "Verified" in the Claude marketplace. That means Anthropic confirmed who the developer is, right?**

Yes. The Slint AI Plugins listing in the Claude marketplace shows Verified as its developer tier, and the marketplace explains the label this way: "Verified plugins come from developers whose identity Anthropic has verified." The statement concerns the identity of the developer behind the plugin.

The same listing files Slint AI Plugins under two categories, Engineering and Code. Those categories match the purpose that the listing gives for the plugin, which is to enhance Claude's ability to work with, debug, and build Slint GUI (graphical user interface) applications.